The managing partner of a growing consultancy wants her firm to reach the highest rank among Anthropic's partners and needs concrete targets for the board. Tier standing in the Claude Partner Network combines three things: certified practitioners, deployed customers and public customer references. The top tier, Global Premier, requires 1,000 certified practitioners, 100 customers across three regions and 15 public customer endorsements. Certifying staff through the Claude Certification Program therefore covers only one of the requirements; the firm also needs the customer count, the regional spread and the endorsements. As for timing, Anthropic's July 23, 2026 announcement set the next tier review, where these criteria would be evaluated across the network, for October 1.